# FAQ: issuer URLs, names and keys in Workload Identity Federation

An issuer in Workload Identity Federation (WIF) represents the OIDC provider whose JWTs a workload exchanges for Anthropic access tokens. Its signing keys come from a JSON Web Key Set (JWKS) in one of three modes: `discovery`, `explicit_url` or `inline`.

**Which URL fields does Anthropic validate?**
There are three: `issuer_url`, `jwks.discovery_base` and `jwks.url`. Any of them that Anthropic connects to must use `https` and port `443`, whether written out or left as the default. The host must be a public DNS hostname that resolves to public IP addresses.

**Can I give an IP address as the host of a URL that Anthropic fetches?**
No. IP literals are not accepted.

**How do I tell which URL failed?**
The response is `400 invalid_request_error`, and the message starts with the field name, as in `issuer_url: url must use https scheme`.

**Does `issuer_url` always have to be publicly reachable?**
No. Anthropic never fetches it in `explicit_url` mode, in `inline` mode, or in `discovery` mode when `jwks.discovery_base` is set. In those cases the value is only compared as a string with the JWT's `iss` claim, so an internal hostname or a non-standard port is allowed. The comparison is exact, including scheme and trailing slashes.

**My JWKS holds the signing key. Can tokens skip `kid`?**
They cannot. The JWT header must carry a `kid` that matches a key in the issuer's JWKS, and tokens lacking one are rejected.

**May I name the issuer after its hostname?**
Only without the dots. An issuer `name`, like a rule or service account `name`, must match `^[a-z0-9-]+$` with a length of 1 to 255 characters. Write `idp-example-com` in place of `idp.example.com`.